When Claude Desktop on Windows connects over SSH with its built-in client and not Microsoft's OpenSSH client, jump hosts, Kerberos and host key checks can produce errors. A jump host yields `<host> needs a jump host, which Claude can’t use here` or `ProxyJump isn’t supported`. Kerberos yields `<host> needs Kerberos, which Claude can’t use here` or `Kerberos isn’t supported`. The host key case shows `Claude can’t check <host>’s key here` or `Host key can’t be checked`. All three have the same remedy, which is getting Desktop onto Microsoft's OpenSSH client.